Two edits, made in two places, let code execution call a tool that a Java application defines for Claude. One is on the tool definition and names the allowed caller. The other is on the next request and sends back the container id from the response just received.

```java
// on the Tool
.addAllowedCaller(Tool.AllowedCaller.CODE_EXECUTION_20260120)
// on the next request
.container(response.container().get().id())
```

The Anthropic Java SDK supports this feature, programmatic tool calling, on the non-beta `client.messages()` endpoint with `CodeExecutionTool20260120`, `Tool` and `ContentBlockParam`.